**My update call succeeded, yet the agent's version number is the same as before. Did the write get lost?**

Most likely the values you sent already matched the stored ones. Agents in Claude Managed Agents (beta) are versioned, and an update generates a new version only when the configuration changes. The API has no-op detection: when an update produces no change relative to the current version, it creates no new version and returns the existing one. Compare the fields in the response with what you sent to confirm.

One related rule still applies. If you supply the optional `version` field and it doesn't match the agent's current version, the request returns a 409 error, even when the fields you send already match the stored values.